**Short-lived tokens for hand-built HTTP requests**

An HTTP request written without an SDK has to supply its own Bearer token to reach Claude Models on Google Cloud (Anthropic managed). The token is a Google access token drawn from Application Default Credentials. It has a short lifetime, so the right habit is to create a new one at the moment of use and not keep a copy. Where the gcloud CLI is installed, this command produces one:

```bash
gcloud auth application-default print-access-token
```